`Anthropic\Bedrock\MantleClient` has a gap in its model coverage. This class is the Amazon Bedrock client of the Anthropic PHP SDK, and four Claude models aren't on it:

- Claude Opus 5.6
- Claude Sonnet 5.6
- Claude Fable 5.2
- Claude Mythos 5.2

Claude Opus 5.5 can be selected on the client, using the Bedrock-style ID `anthropic.claude-opus-5-5`, which has the `anthropic.` prefix.